# How to Fill In the Salesforce Connect Form in Claude Tag

This procedure adds the Salesforce connector to Claude Tag. It assumes that a connected app with the client credentials flow enabled already exists in Salesforce.

**Collect three values from Salesforce.**

- The app's **Consumer Key**, which is the client ID. It appears on the app's **Settings** tab.
- The app's **Consumer Secret**, which is the client secret.
- The org's My Domain host, for example `yourcompany.my.salesforce.com`.

**Add the connector.**

1. Open **Organization settings > Claude Tag > Claude's connectors**.
2. Click **Add** and select **Salesforce**.
3. Paste the Consumer Key into **Client ID**.
4. Paste the Consumer Secret into **Client secret**.
5. In **Token URL**, enter the org's token endpoint, in the form `https://yourcompany.my.salesforce.com/services/oauth2/token`.
6. Skip **Scopes** unless your Salesforce app requires specific scopes. The field is optional and sits on the **Advanced** tab.
7. Enter your org's host in **Allowed websites**, for example `yourcompany.my.salesforce.com`. The example host that the field displays can't resolve, so this step is required.
8. Click **Connect** to save the connector.

The My Domain host is used twice in the form. It is part of the full address in **Token URL**, and it stands alone in **Allowed websites**.

Before step 8, note that the first credential added for a service from the **Claude's connectors** tab is on in every workspace and channel as soon as it is saved. Settle any narrower reach before you click **Connect**.